Sometimes Windows paths keep priority in WSL even after nvm has been loaded in the shell, which affects Claude Code installed there with `npm install -g`. Putting the Linux Node directory at the front of `PATH` settles the order:

```bash
export PATH="$HOME/.nvm/versions/node/$(node -v)/bin:$PATH"
```

Two shortcuts are best left alone. Removing Node.js from Windows is a poor choice when Windows development depends on it. Disabling Windows PATH importing means WSL can no longer call Windows executables, and the setting that does this is `appendWindowsPath = false`.